**What to call a third-party registry and what to call the official one**

When a third party runs its own service and exposes an API that follows the OpenAPI spec defined by the MCP Registry (an MCP Registry API), that service is called an "MCP registry", with "registry" in lowercase. The Model Context Protocol (MCP) service reached at `https://registry.modelcontextprotocol.io`, which is still in preview, carries the capitalized names instead: "Official MCP Registry" or "The MCP Registry". Capitalization is what separates a third-party service from the official one.